**Decision guide: does the Wix connector for Claude cover the job?**

The Wix listing in the Claude marketplace describes what the connector is for. The cases below match common starting points against what that listing says.

*There is no site yet.* The listing says that a user can create a professional website from a prompt.

*A site already exists, written in code.* According to the listing, the user can bring that site to Wix and publish it with hosting and the user's own domain.

*A site already exists, made with another AI tool.* The same route applies, because the listing names sites built "with code or another AI tool" together.

*The site needs to sell.* Selling products and taking payments are both among the business tasks that the listing names.

*The business runs on appointments or events.* Scheduling appointments and managing events are listed as well.

*The work is ongoing upkeep.* The listing covers keeping track of customers and updating content and forms.

For the business tasks, the listing says the user works from the same place where the site was created or published, "all just by asking the chat".

Someone checking the connector's tool list for site-related entries will find three of them: `ListWixSites`, `ManageWixSite` and `CallWixSiteAPI`. The listing gives these tools by name only, so the capabilities in this guide come from its written description of the connector as a whole.